**`ModelListParams.builder().addBeta(...)` is missing in the new Java SDK. Did beta headers on the Models API get dropped altogether?**

They moved to the beta package. In the Claude Java SDK for API version `2026-10-21`, `ModelListParams` and `ModelRetrieveParams` from `com.anthropic.models.models` have no `betas()` accessor, and their builders offer neither `betas` nor `addBeta`. Classes with the same names live in `com.anthropic.models.beta.models`, and those are what `client.beta().models()` takes.

```java
import com.anthropic.models.beta.models.ModelListPage;
import com.anthropic.models.beta.models.ModelListParams;

ModelListPage page = client.beta().models().list(ModelListParams.builder()
    .addBeta(beta)
    .build());
```

The builder chain reads exactly as before. What differs is the pair of imports and calling `client.beta().models()` in place of `client.models()`.